**Users who step away between messages**

Fatima builds an appliance-repair assistant on the Messages API. Technicians ask a question, work on the machine for twenty minutes, then return with another. By then the prompt cache, which expires five minutes after the start of the last request that used it, is gone.

A one-hour cache fits users who often need more than five minutes. She adds `"ttl": "1h"` to `cache_control` on every request in the Python SDK, where `client` is `anthropic.Anthropic()` and `messages` is the conversation so far:

```python
response = client.messages.create(
    model="claude-opus-5-5",
    max_tokens=4096,
    cache_control={"type": "ephemeral", "ttl": "1h"},
    messages=messages,
)
```

Writing to the one-hour cache costs twice as much as normal input. It therefore saves money only if at least two later requests read the cached text, so Fatima checks that conversations usually continue that long.